Incognito mode in Claude, which starts a temporary chat that isn't saved to history or memory, is currently only available for chats outside of projects. The ghost icon that enables it doesn't appear when a chat is started within a project. For a single chat in a project, the alternative is to turn memory off: switch off "Memory" in the "+" menu before sending the first message.